**Q: I administer our organization on claude.ai. How do I stop skills from syncing to Claude Code for all our members, and what happens to the copies they already downloaded?**

Turn off the **Plugins and skills** setting on claude.ai, which stops skill syncing to Claude Code for everyone in the organization. The skills that were already downloaded stop loading and move to a `.trash/` folder. Their files stay recoverable there until Claude Code deletes them, so recovery isn't available indefinitely. An organization also has a second control, which is setting `syncClaudeAiSkills` to `false` in Claude Code managed settings. That key stops the download of claude.ai skills in terminal sessions.